**`prefix_mismatch_behavior: "drop_block"` acts on requests, not on your records**

`prefix_mismatch_behavior: "drop_block"` (Claude API beta header `thinking-binding-controls-2026-08-01`) makes the API drop invalid thinking blocks from a request to a model with preserved thinking, such as `claude-sonnet-5-6`. The history you keep still contains those blocks afterwards. For that reason, once you have removed a secret, personal data, or injected text from a conversation, delete the invalid thinking blocks by hand rather than relying on the setting. Deleting by hand is also the way forward in any setup where you can't send the setting at all.